**An inventory of stored files, with dates**

*Long-time Claude API user, first time scripting housekeeping. I want to print every file along with when it was created, then drop one I no longer need. Which Python SDK methods cover that?*

Both belong to the Files API, the same API that serves downloads of documents generated by Agent Skills. Iterate over `client.files.list()` to go through all files; every item exposes `filename` and `created_at`. To remove a file, give its ID to `client.files.delete`:

```python
client = anthropic.Anthropic()

for file in client.files.list():
    print(f"{file.filename} - {file.created_at}")

client.files.delete(file_id="file_011CNha8iCJcU1wXNR6q4V8w")
```

Replace the sample value with the ID of the file you want removed. The delete call takes that `file_id`, not the filename.